The `ingress` list in the `claude-runner-egress` NetworkPolicy controls which in-cluster traffic may reach Claude Code self-hosted runner pods that use the self-hosted Agent Proxy (public beta). As written, it opens the runner's health port, 8080, to one monitoring namespace:

```yaml
  ingress:
    - from:
        - namespaceSelector:
            matchLabels:
              kubernetes.io/metadata.name: <monitoring-namespace>
      ports:
        - port: 8080
          protocol: TCP
```

Put your own monitoring namespace in place of `<monitoring-namespace>`. If no monitoring in the cluster reads the health port, delete the whole list. If you scrape session metrics, add port `9464` under `ports`.